To convince Anthropic that an Azure subscription belongs to her employer, a developer on a ski resort's internal staff-rostering tool starts drafting a letter for the finance director to sign.

Claude Platform has its own proof: a linked cloud account. After the subscription's ID is entered in the Verification Portal, an admin runs a short setup in the cloud and the portal checks the outcome. The evidence lies in who can perform that setup. It can be run only by a person who administers the AWS account, Google Cloud project, or Azure subscription, so a completed link shows Anthropic that the account is the organization's.

The admin should know what the step called "grant verification access" does. It gives Anthropic read access, the extent of which differs by cloud, and the organization can remove that access later. Unlinking the account is a different matter, which only Anthropic can do.